**Short hostnames stop resolving on Docker Compose**

A veterinary clinic network runs its scheduling agent on self-hosted Claude Managed Agents 0.17.0 with Docker Compose. Its settings refer to outside machines by single-word names with no dots, such as `proxy`. In 0.20.0 those names no longer resolve.

For an upgrade from 0.17.0 or earlier, the fix depends on where a name is used. If it appears in an `issuer_url`, in a vault credential, or in a URL that an existing session uses, the name has to stay, since tokens and credentials rely on it. The developer opens `docker-compose.yml` and maps the name to its address under `extra_hosts` for the `cma-server` service. Any `cma-egress` service gets the same mapping.

Every other dotless name for an outside host has a simpler remedy: the developer replaces it with the fully qualified name.